A research librarian helping a lab team recalls that the key message had a link in it, or perhaps an attachment, and that someone had pinned it or marked it with a reaction. She cannot remember the words, only these traits.

Content filters handle this. The slack-search skill, part of the partner-built Slack plugin in anthropics/knowledge-work-plugins, lists five of them:

```
is:thread      only threaded messages
has:pin        pinned messages
has:link       messages containing links
has:file       messages with file attachments
has::emoji:    messages with a specific reaction
```

Each filter selects Slack messages by what they contain or how they were marked. The librarian could try `has:link` or `has:file` for the attachment question, `has:pin` if she trusts her memory of the pin, `has::emoji:` for a particular reaction, and `is:thread` if the message sat inside a thread.